Migrating a large codebase is Amara's task this quarter, and she has one Claude Agent SDK agent doing all of it. The run is long and expensive. Along the way the agent handles self-contained chores, such as searching each module for outdated calls, and all that material piles into the same conversation as the main migration plan.

Subagents fit this case. For long or expensive tasks, the Agent SDK lets you offload isolated work to subagents, which keeps the main agent's context lean. Context here means the material the agent carries in its context window as the loop runs.

Amara separates out the pieces that stand alone, like the per-module searches, and hands those to subagents. To follow them, she can use the `SubagentStart` and `SubagentStop` hooks, callbacks that fire when a subagent spawns or completes, in either Python or TypeScript.